**Checking what context Claude was given in an Agent SDK session**

To confirm whether a piece of context such as project instructions, output style instructions or the skill list reached Claude, you need the outgoing request itself. Claude Code delivers that context as system reminders, messages it inserts into the conversation alongside your prompts. Two logging routes capture them: raw request logging with `OTEL_LOG_RAW_API_BODIES`, and a logging proxy that you point `ANTHROPIC_BASE_URL` at. Inspecting the Claude Agent SDK message stream is not a substitute, since reminders never appear among the messages your application reads.